**No run and no History entry after a PR arrived**

If a pull request was opened, no session started, and nothing new shows under **History**, one explanation is that the PR originated in a fork. Fork pull requests are excluded from starting sessions, and the skip isn't recorded in that list. This rule applies to GitHub triggers on cloud scheduled tasks in Claude Code, the research preview feature once known as routines, so check where the PR came from before changing the trigger.